Because of a sore wrist, Yuki avoids the mouse, and going back to an earlier point in a conversation in the Claude Code extension for VS Code is something she wants to do from the keyboard. She also dislikes staring at a spinner without knowing whether anything is still happening.

Claude Code 2.1.83 (March 25, 2026) brought two changes to the VS Code extension that cover this. It added a keyboard-navigable rewind picker, opened by pressing Esc twice or by typing `/rewind`. It also made the spinner turn red and show "Not responding" when the backend had not responded for 60 seconds.

Yuki presses Esc twice and makes her choice in the picker with the keyboard. When the spinner goes red, she knows that 60 seconds have passed without a response from the backend.